A transit agency's trip-help assistant, built on Claude, has just finished a test run, and the developer is about to paste a link to the results into the team channel. The headline score is good. Lower in the table, a handful of rows show `latency_s` at `0.0`, and one row has an empty `usage`.

The link should wait. Numbers from an eval of a Claude app (input examples run through the app and graded) need a sanity check before they appear anywhere, whether in chat, in `metrics.md` or in `report.html`. The test is that every metric on every row is both present and plausible. A zero in a column that should never be zero indicates a bug in the runner, the script that executes the cases. On spotting one, the developer stops, holds the output back, fixes the cause, and shares results once the rows pass the check.